An energy-analytics company has a Go service and a Java dashboard that both need to show when old Google Cloud keys and buckets can be dropped. A developer copies field names from one codebase to the other, and they don't match.

The values come from the data controls API, a beta API on the Claude API that sets buckets and keys for Enterprise Frontier Safeguards (EFS, beta) on Google Cloud's Agent Platform. Some SDK languages spell the fields differently:

| Field | Java, PHP | C#, Go |
|---|---|---|
| `retired_keys` | `retiredKeys` | `RetiredKeys` |
| `retired_buckets` | `retiredBuckets` | `RetiredBuckets` |
| `expires_at` | `expiresAt` | `ExpiresAt` |

The first two list keys and buckets that EFS no longer uses for new data, and the third gives the time until which each must be kept. The Go service reads `ExpiresAt`, while the Java dashboard uses `expiresAt`.